**Stable-first versus variable-first: the Claude Cookbook measurement**

"Cost Optimization on the Claude API," a Claude Cookbook guide published August 9, 2026, compared two orderings of a cached system prompt by asking one question about three insurance claims. Variable-first put a ~1.1K-token per-claim packet ahead of the manual and cost $0.2784. Stable-first put the manual first, set the cache breakpoint after it, left the packet last, and cost $0.1273. That was 54% cheaper in the recorded run, because the manual was written to the cache on claim 1 and read back on claims 2 and 3. Live runs may produce different numbers.